A security team at a streaming service has a collector that pulls Claude sign-off changes into its SIEM without trouble. A developer reuses the same key, which holds only `read:compliance_activities`, for a new job that fetches each control's status right now. That key lacks the scope the second job needs.

The Compliance API exposes Security posture, the claude.ai page that rates settings against Anthropic's recommended controls, in two places with different scopes:

| What you read | Scope needed |
| --- | --- |
| Security posture activities in the Activity Feed | `read:compliance_activities` or `read:org_audit` |
| Current results from the Security posture endpoint | `read:compliance_org_data` or `read:org_audit` |

The new job needs a Compliance Access Key with `read:compliance_org_data` or `read:org_audit`. A single key can serve both jobs if it holds `read:org_audit`, or both `read:compliance_activities` and `read:compliance_org_data`.